# The `/usage` breakdown in Claude Code

`/usage` is a Claude Code command whose breakdown splits recent usage among skills, subagents, plugins, and MCP servers, showing each as a share of the total. This attribution is available on the Pro, Max, Ultra, Team, and Enterprise plans. The user runs it at the prompt in a session on their own machine, where it helps show whether they still use a given plugin.

```text
/usage
```